A bakery wholesaler parses handwritten-style order messages with Claude Opus 4.5 on Amazon Bedrock (bedrock-runtime), with reasoning switched off to keep order intake quick. A migration ticket says to move the parser to Amazon Bedrock, and the assignee assumes that two platforms with nearly the same name offer the same models.

For turning off thinking through the Messages API, they don't. Amazon Bedrock lists fewer models than Amazon Bedrock (bedrock-runtime), and Claude Opus 4.6, Opus 4.5 and Sonnet 4.6 are the ones missing.

The seven models listed for Amazon Bedrock are Claude Opus 4.8, Opus 4.7, Sonnet 5 and Haiku 4.5, plus Claude Opus 5, Haiku 5.5 and Sonnet 5.5, which allow it only at `high` effort or lower. The wholesaler can stay on bedrock-runtime with Claude Opus 4.5 or pick one of those seven. Claude Opus 5 and Haiku 5.5 take `thinking.type` `disabled`, and Claude Sonnet 5.5 takes `between_tools`.